# Service accounts in the Claude API

A service account in the Claude API is a named identity that belongs to an organization and does not represent a person. An organization might create one called `ci-deploy-bot`. Each service account exists within the organization of the caller who is making API requests.

## What the object holds

A service account is a pure identity, made up of a name and an organization. Authorization is kept on whatever references the service account, namely the federation rules that point at it. An administrator who wants to know who `ci-deploy-bot` is reads the service account. An administrator who wants to know how it is authorized looks at the federation rules that reference it.

## How it is identified

Every service account has an ID that begins with `svac_`. A full ID looks like `svac_01SDCCSbTxrXDpWc1phhtcfK`. The name and the ID are different values, and lookup is done by ID.

## How one is fetched

The Get Service Account endpoint returns one service account when given its ID:

```
GET /v1/organizations/service_accounts/{service_account_id}
```

For the ID above, the path becomes `/v1/organizations/service_accounts/svac_01SDCCSbTxrXDpWc1phhtcfK`. The call must be authenticated with an OAuth access token that carries the `org:admin` scope. An Admin API key does not work on this endpoint.